**Two starter requests compared: manual budget versus adaptive thinking with tools**

**Starter A** uses manual extended thinking on Claude Sonnet 4.6 and adds the beta header for interleaved thinking (thinking between tool calls). The header still works on this model but is deprecated. From the `ant` CLI, the Claude API request body is YAML in a heredoc:

```bash
ant beta:messages create --beta interleaved-thinking-2025-05-14 <<'YAML'
model: claude-sonnet-4-6
max_tokens: 16000
thinking:
  type: enabled
  budget_tokens: 10000
tools:
  - name: calculator
    description: Perform arithmetic calculations.
    input_schema:
      type: object
      properties:
        expression:
          type: string
      required:
        - expression
  - name: database_query
    description: Query the product database.
    input_schema:
      type: object
      properties:
        query:
          type: string
      required:
        - query
messages:
  - role: user
    content: "Total the stock value of product C."
YAML
```

The Anthropic Python SDK sends the same request with `client.beta.messages.create` and `betas=["interleaved-thinking-2025-05-14"]`, then inspects the reply:

```python
for block in response.content:
    match block.type:
        case "thinking":
            print(block.thinking)
        case "tool_use":
            print(block.name, block.input)
        case "text":
            print(block.text)
```

**Starter B** uses adaptive thinking on Claude Opus 5.6 through the ordinary `client.messages.create`, and completes the loop in two requests. The first passes `model="claude-opus-5-6"`, `max_tokens=16000`, `thinking={"type": "adaptive", "display": "summarized"}`, `tools=[weather_tool]` and the user's question. Claude Opus 5.6 calls the tool, possibly after thinking. Below, `response` is that first reply and `weather_tool` is your `get_weather` definition:

```python
tool_results = [
    {"type": "tool_result", "tool_use_id": block.id, "content": "Current temperature: 72°F"}
    for block in response.content
    if block.type == "tool_use"
]

continuation = client.messages.create(
    model="claude-opus-5-6",
    max_tokens=16000,
    thinking={"type": "adaptive", "display": "summarized"},
    tools=[weather_tool],
    messages=[
        {"role": "user", "content": "What's the weather in Paris?"},
        {"role": "assistant", "content": response.content},
        {"role": "user", "content": tool_results},
    ],
)
```

Each `tool_use` block yields one `tool_result` tied to it by `block.id`, and the list becomes a `user` message placed after the untouched assistant content. The final answer is in the `text` blocks of `continuation.content`. Starter A's `thinking` setting cannot move to Claude Opus 5.6, because Claude 4.7 and later models return a 400 error for `type: enabled`.